**The formula for `task_budget.remaining`**

`task_budget.remaining` is `total` minus the token usage of every message your code has removed from the history so far. It is used after client-side compaction with Claude task budgets, the advisory allowance for an agentic loop (beta header `task-budgets-2026-03-13`). In Python, the subtraction can go directly into the `output_config` sent to the Claude API:

```python
tokens_spent_so_far = 45000  # usage of removed messages

output_config = {
    "task_budget": {
        "type": "tokens",
        "total": 128000,
        "remaining": 128000 - tokens_spent_so_far,
    },
}
```

The result here is 83,000. Messages that are still being sent stay out of `tokens_spent_so_far`.